**Q: Our team runs on Claude Platform on AWS. I figured I'd archive a deployment with the usual Anthropic bearer key. Does the call look the same there?**

It looks different. On Claude Platform on AWS, the request that archives a Managed Agents deployment (beta) goes to a regional AWS host and is signed with SigV4, AWS's request-signing scheme, using your AWS credentials:

```bash
curl https://aws-external-anthropic.$AWS_REGION.api.aws/v1/deployments/$DEPLOYMENT_ID/archive \
    -X POST \
    -H 'anthropic-version: 2026-10-21' \
    -H 'anthropic-beta: managed-agents-2026-04-01' \
    --aws-sigv4 "aws:amz:$AWS_REGION:aws-external-anthropic" \
    --user "$AWS_ACCESS_KEY_ID:$AWS_SECRET_ACCESS_KEY" \
    -H "x-amz-security-token: $AWS_SESSION_TOKEN" \
    -H "anthropic-workspace-id: $ANTHROPIC_AWS_WORKSPACE_ID"
```

The region shows up twice, in the hostname and in the `--aws-sigv4` string. The access key and secret go in `--user`, the session token in `x-amz-security-token`, and the workspace ID in the `anthropic-workspace-id` header. The path after the host is the standard `/v1/deployments/{deployment_id}/archive`.